**I've heard Rakuten mostly uses Claude Code for small, quick jobs. Is that where they plan to keep it?**

No. Anthropic's case study on Rakuten says the company was expanding its use of Claude Code from handling quick tasks to managing complex, multi-hour workflows, which it expected to become routine parts of development. Rakuten already had an example of a long job. Kenta Naruse, a Machine Learning Engineer there, gave Claude Code the task of implementing an activation vector extraction method in vLLM, an open-source library, and Claude Code finished it in seven hours of autonomous work in a single run.